**The `mcp_tool_listing` response block**

`mcp_tool_listing` is a content block that opens a Claude Messages API response when an MCP connector server is added mid-conversation (beta). One appears for each server whose tool list the API fetched, and it carries `mcp_server_name` and `tools`. Because these blocks come first, code should branch on each block's `type` and not read `content[0]`. With `response` returned by `client.beta.messages.create` in the Python SDK:

```python
for block in response.content:
    match block.type:
        case "mcp_tool_listing":
            print(block.mcp_server_name, [tool.name for tool in block.tools])
        case "text":
            print(block.text)
```